**Fetching the job list from a Google Cloud setup**

Kenji is a platform engineer at a game studio that works on Google Cloud. He wants a list of the studio's agent jobs, but the command he found uses an Anthropic API key, while he signs in with `gcloud`.

For Google Cloud (Anthropic managed), the Managed Agents beta's List Deployments call goes to `claude.googleapis.com`. The project and the workspace are part of the URL path, which ends in `/invoke/v1/deployments`:

```bash
curl https://claude.googleapis.com/v1/projects/$ANTHROPIC_GOOGLE_CLOUD_PROJECT/locations/global/workspaces/$ANTHROPIC_GOOGLE_CLOUD_WORKSPACE_ID/invoke/v1/deployments \
    -H 'anthropic-version: 2026-10-21' \
    -H 'anthropic-beta: managed-agents-2026-04-01' \
    -H "Authorization: Bearer $(gcloud auth application-default print-access-token)"
```

The bearer token is the output of `gcloud auth application-default print-access-token`. Kenji fills in the two environment variables, keeps the location `global`, and sends the `anthropic-version` and `anthropic-beta` headers as shown.